**Architect here. How do I decide between our operator service account and per-customer tokens for Claude Linked billing?**

Look at where the calling code runs and how much you control it. In Claude Platform Linked billing (Claude Platform OAuth, beta), every linked customer has a credential of their own: an OAuth access token that can bill that customer and nobody else. Use it when code you don't fully control calls Claude for one customer, such as an agent's sandbox or a single-tenant deployment. A bug or leak in that code is then confined to billing that one customer. If every request that bills a customer originates in your own back end, these credentials aren't needed, and you bill customers as your operator service account.